**Is the OpenAlex connector for Claude only good for finding papers, or can a library or funder get something out of it too?**

Paper search is only part of it. OpenAlex's listing in the Claude marketplace says the connector also answers the questions that research offices, libraries and funders ask. Its examples are about people, journals and organizations: finding the researchers at a university who work on a topic, finding the open-access journals in a field that have no fees, and finding the companies in a country that publish on a technology. OpenAlex is an open index of scholarly research that, per the listing, links 100 million+ author profiles to institutions, journals, funders and topics.